A property-management company added a DNS record months ago to launch Claude account login on `example.com`. It is now moving tenant logins to `tenants.example.com`, and the developer is about to ask IT for another record and a yearly reminder to redo the proof.

Neither request is needed. For a Sign in with Claude OAuth app, a proven domain covers itself and its subdomains, and it stays proven. A domain becomes proven when you add the TXT record from the Claude Console's **Prove your domain** step, click **Check**, and see it read **Proven**.

Because `example.com` is proven, `tenants.example.com` is covered. With the homepage still on `example.com`, a new redirect URI (the address that the browser returns to after sign-in) on the subdomain starts no review of the live app. Signing in with Claude is a Beta Service, and its behavior can change.